A cluster administrator is asked to give a science team access for automated binder design jobs and wants to grant as little as possible.

For Route B of Binder Gauntlet, Anthropic's binder design plugin, the Kubernetes requirement is one namespace and an identity scoped to it. That identity can create, get, list, watch and delete Jobs, Pods and PersistentVolumeClaims, read `pods/log` and use `pods/exec`, with nothing cluster-wide and no node access. The cluster README offers a Role of roughly this shape, bound to a user or service account:

```yaml
kind: Role
apiVersion: rbac.authorization.k8s.io/v1
metadata: {name: binder-design, namespace: <your-namespace>}
rules:
  - {apiGroups: ["batch"], resources: ["jobs"], verbs: ["create", "get", "list", "watch", "patch", "delete"]}
  - {apiGroups: [""], resources: ["pods", "persistentvolumeclaims"], verbs: ["create", "get", "list", "watch", "patch", "delete"]}
  - {apiGroups: [""], resources: ["pods/log"], verbs: ["get"]}
  - {apiGroups: [""], resources: ["pods/exec"], verbs: ["create", "get"]}
```

The README calls this enough on a default cluster, but the administrator should check it against admission policies, because some sites also require quotas, priority classes or pod-security labels on the namespace.